A contractor finishing work on a hotel booking chatbot wants to sign out of the Claude API. Her shell still points API traffic at the client's proxy through `ANTHROPIC_BASE_URL`.

In the Anthropic CLI, `ant auth logout` deletes the active profile's tokens, and `--all` deletes every profile. From `ant` 2.9.0 it also revokes the tokens. Revocation goes to the profile's saved `base_url`, or else to `ANTHROPIC_BASE_URL`, so a proxy or gateway named in that variable would receive them. The safe form removes the variable for the one command:

```sh
env -u ANTHROPIC_BASE_URL ant auth logout
```

PowerShell has no `env`, so the equivalent there is:

```powershell
$env:ANTHROPIC_BASE_URL = $null; ant auth logout
```

She should run the PowerShell form in a new window, since it clears the variable in whichever window it runs.